**Q: I assumed the IDC study on Claude Code covered tech companies that had been using it for years. Is that right?**

No, on both counts. For the IDC Business Value Solution Brief for Claude Code, which Anthropic sponsored, IDC interviewed engineering leaders at companies in financial services, manufacturing, healthcare, and professional services. The interviews took place in Q1 and early Q2 of 2026, when most of the four organizations were only months into broad production use. IDC asked the leaders how they use Claude Code, where in the software development life cycle they see the most value, and how the tool affects the future of their teams' work.